Gabriel, a sales engineer, had switched off one connector in Claude Desktop and set another tool so Claude checks with him before using it. His company is migrating to the Enterprise Admin Console, and he wonders whether he must redo those choices.

With automatic import on, Claude Desktop 20.12914.0 or later carries over users' choices to turn off tools and connectors, or to have Claude ask before it uses a tool. One exception applies: the choices don't transfer to a connector that has a different name in the organization, so Gabriel would have to set them again for a renamed connector. On some earlier versions, tools he had turned off are on again after the move, so he should review them if his device migrates on an older release.